**Glossary: Linked billing terms that customers ask about**

These definitions apply to Linked billing, a beta feature of Claude Platform OAuth in which a customer's Claude organization pays for a developer's app's Claude usage. As a prerelease Beta Service, its behavior can change.

**Approver.** The person who links an organization to the app. This person needs the Admin or Billing role in the organization being linked. Someone who holds neither role in any organization that's eligible to link is offered no organization at all.

**Spend cap.** The monthly amount that the customer sets for one app. During approval it is entered on the **Set a monthly spend limit** screen, in whole US dollars. The field is blank when the screen opens.

**Continue without a limit.** The alternative to typing an amount, which the person has to click and then confirm. The label is narrower than it sounds: it means only that no new cap is saved. A cap that the customer saved for the app on an earlier occasion keeps applying, and if there is none, the customer's default cap takes over. Before the app is live, different cap rules are in effect.

**Linked platforms page.** The page at https://platform.claude.com/keys/linked-platforms where a linked customer changes the cap or unlinks the app. Approval, cap setting and unlinking all take place on pages that Anthropic runs, outside the developer's product, and engineers have to plan for what their app can't see.

**Linked billing emails.** Messages from Anthropic to the customer organization's Admin and Billing members. They go out when the connection is made, when spend reaches 80 percent of the app's cap, and when the customer unlinks the app.